Elena manages a team of enterprise reps and is tired of plans that say "deepen the relationship" without naming who does what or when.

The template in the Common Room plugin's `generate-account-plan` command, in Anthropic's `anthropics/knowledge-work-plugins` repository, sets a required shape for each entry in the plan's last three sections:

```
### Opportunities
1. [Signal-backed opportunity with specific next step]

### Risks
1. [Signal-backed risk with mitigation]

### Prioritized Action Items
1. [Specific action] — [Owner suggestion] — [Timeline]
```

"Signal-backed" means supported by the signals gathered for the account, such as product, community or intent signals. An opportunity comes with a specific next step, and a risk comes with a mitigation. Each action item has three parts: the specific action, a suggested owner and a timeline. The owner is a suggestion, which Elena can confirm or reassign when she reviews the plan.